**`users` and `user` queries in the Zoom GraphQL API**

`users` and `user` are the two user queries shown in the GraphQL reference of the partner-built Zoom plugin in Anthropic's knowledge-work-plugins repository. `users(first: 100)` lists users as `edges` and `node` entries with `pageInfo`:

```graphql
query ListUsers {
  users(first: 100) {
    edges {
      node {
        id
        firstName
        lastName
        email
        department
        type
        status
      }
    }
    pageInfo {
      hasNextPage
      endCursor
    }
  }
}
```

`user(id: $userId)` fetches one user, with `$userId` of type `ID!` and fields such as `timezone`, `createdAt` and `lastLoginTime`. The API is in beta.